**Whose rule counts when the company and a team both wrote one?**

Priya runs platform engineering at a logistics firm. She wrote company-wide review rules, then found that several teams keep their own rules for the same files, and she can't tell whose version decides a pull request.

Claude Approvals settles this with a parent and child relationship. The organization policy, the `.claude/approvals.yml` kept in the config repository, is the parent of each repository's root policy file. The `nested` key therefore works as it does in any parent policy file, and Priya sets it on the organization's rule, to `overwrite` (the default), `inherit` or `bypass`. That value decides whether the organization's rule or the repository's rules win.

```yaml
# .claude/approvals.yml, in claude-config, under rules
  - purpose: "A change under .claude takes two people."
    paths: ["org:**/.claude/**"]
    nested: inherit
    verdict: { claude: comments, seats: 2 }
```